At the end of a hackathon, Olu runs `terraform destroy` to clear the Claude resources his team created for a carpool-matching prototype. Instead of finishing, the command ends with an error, and a resource he expected to be archived is still in place.

Deletion protection is a likely cause. Some resources in the Anthropic Terraform provider have it, and it is on by default, so Olu never had to enable it. As long as it stays on, `terraform destroy` stops with an error and doesn't archive or delete the resource.

The guard matters because several destroy actions can't be reversed: destroying an `anthropic_workspace`, for instance, permanently archives the workspace and its Developer API keys. Not every resource has deletion protection. Each resource's arguments and attributes are on its Terraform Registry reference page (https://registry.terraform.io/providers/anthropics/anthropic/latest/docs), which Olu consults before retrying.